**Agents that need to remember between sessions**

A support agent benefits from recalling a user's preferences and how common issues were resolved. An assistant doing research gains from building up domain knowledge over many sessions, and a data analysis agent from retaining what a dataset is like and which techniques worked on it. All three needs, like that of a code reviewer storing bug patterns, fit the Claude API memory tool, type `memory_20250818`. It is a client-side, file-based tool that a Claude Cookbook tutorial of May 22, 2025 listed as in beta.